Tool metadata can feed into the ranking of results in a tool search system for Claude, where a `tool_search` tool returns relevant tools on demand. The Claude Cookbook recipe "Tool search with embeddings" (November 24, 2025) suggests this as a way to extend its client-side implementation. The kinds of metadata it mentions are usage statistics, cost information and reliability scores.